Solar installers use a tablet app that scrolls to the evidence for each answer. The developer wrote one helper that adds 1 to every location number before display. Links into the PDF inverter manual now open a page too late.

The numbers come from the Claude API's citations feature, and they don't all count from the same start:

| Location | Applies to | Counts from |
|---|---|---|
| Page number range | PDFs | 1 |
| Character index range | Plain text documents | 0 |
| Content block index range | Custom content documents | 0 |
| Document index | All documents in the request | 0 |

PDF page numbers are already 1-indexed, so the helper should leave them alone. The other three are 0-indexed positions. End values of page, character and content block ranges are exclusive, meaning the range stops just before the end value.